Payload debugging has eaten a day for the developer of a hotel housekeeping scheduler, who reads every 400 as a malformed request. Her code calls the Claude API from a `limited` cloud sandbox on Claude Managed Agents (beta), where a 400 can instead be a sandbox restriction. There are three such cases:

- A Messages API request redeeming a fallback credit gets a message including `cannot be redeemed from a sandbox with restricted network access; retry without it`.
- Validating an `mcp_oauth` vault credential gets one starting with `Requests sent from a sandbox with restricted network access are not allowed to validate a credential.`
- Other restricted 400 calls get one starting with `Requests sent from a sandbox with restricted network access are not allowed to use this endpoint.`

If her message matches, she moves the call out of the sandbox. The first case can also be retried without the credit.